The Claude apps gateway ties a developer's onboarding and offboarding to the organization's identity provider. To onboard a developer, the organization adds that person to the identity provider. To offboard one, it removes the person from the identity provider. The gateway is a self-hosted control plane for Claude Code deployments, and it offers corporate SSO (single sign-on) login.